**Design note: automatic recovery in unattended Claude Code runs**

Non-interactive sessions, which include `-p` runs, Agent SDK runs and cloud sessions, may have nobody available to resend a prompt. Three recovery behaviors determine which failures reach the calling script.

*The reply never begins.* When a streaming request receives no response headers by the first-byte deadline, Claude Code abandons it early instead of waiting out `API_TIMEOUT_MS`, and resends it if the retry budget permits. A second miss closes the turn with `API Error: No response from API`, which includes each wait, for example "waited 3m, then 10m on the retry". Setting `CLAUDE_CODE_RETRY_WATCHDOG` changes that outcome: Claude Code continues to retry within its retry budget and does not end the turn at that point.

*The stream breaks after thinking alone.* A dropped, duplicated or damaged stream event that arrives when only Claude's thinking is complete leads Claude Code to issue the request again. If the repeated streams fail identically, the final message is one of these:

```text
Part of the response never arrived and no response was produced. Try again.
The response stream was malformed and no response was produced. Try again.
```

*The response is cut off after some text.* In a non-interactive session, a truncated main-conversation response that holds text and no tool calls is continued from where it stopped. `The response above may be incomplete.` surfaces only when those continuations are exhausted; before v2.1.246, it ended the turn on the first cut-off. With `--output-format json` or `stream-json`, the notice is reported in the `result` field.